Reps at an industrial packaging supplier nearly always use three of their Claude assistant's procedures together: one formats reports, one queries the pipeline, and one updates customer records. The developer finds the trio untidy and has drafted a combined version.

The procedures are Agent Skills, and evaluations decide whether they merge. The progression looks like this:

- Start: `formatting-sales-reports`, `querying-pipeline-data`, `updating-crm-records`
- Consolidate: `sales-operations`

The merge should happen only when the consolidated Skill's evaluations confirm performance equivalent to the individual Skills it replaces. The developer therefore evaluates `sales-operations` on reporting, pipeline and CRM queries and compares the results with those of the three originals. If the combined Skill does worse on, say, record updates, the narrow Skills stay in place.